On her Windows laptop, Nadia typed `build\index.js` into Claude for Desktop's settings file, since that short path works when she is standing in her project folder. The weather tools never appeared.

Two rules apply to the path of a Model Context Protocol (MCP) server in `claude_desktop_config.json`, the file where Claude for Desktop's servers are configured. The path must be absolute; running `cd` in Windows Command Prompt, or `pwd` on macOS and Linux, prints the current folder's full location. On Windows, the JSON path also needs double backslashes (`\\`) or forward slashes (`/`).

```json
{
  "mcpServers": {
    "weather": {
      "command": "node",
      "args": [
        "C:\\ABSOLUTE\\PATH\\TO\\PARENT\\FOLDER\\weather\\build\\index.js"
      ]
    }
  }
}
```

Nadia runs `cd` in her project folder, builds the full path from the result, doubles each backslash, saves the file and restarts Claude for Desktop.